Marisol estimates jobs for a small bracket shop that has never linked any of its software to an AI tool. A request for 200 stamped brackets is on her desk, along with a filled-in intake form and a spreadsheet of last year's costs, and she wonders whether she can get a quote drafted before IT approves any integration.

She can. The quote-build skill in Anthropic's Claude for Manufacturing plugin runs with no connector at all. It works from the intake form plus cost figures she pastes into the conversation. For each data source that is missing, such as the ERP, purchase-order history, a planning export or the plant's quote template, the skill defines a specific fallback and usually a label, so the gaps in the quote are visible. The plugin is a reference implementation, provided as is and not actively maintained.